**I've always assumed that if Anthropic penalizes one of my users, my whole integration goes down with them. True with user profiles?**

That isn't how enforcement actions on Claude Platform user profiles work. An enforcement action is a restriction or a ban, and it applies to a single profile, which represents one of your end customers. For as long as the action stays open, Anthropic can refuse some or all of the inference requests that carry that profile's ID. Requests for your other end customers aren't affected by it. So if the profile for customer A is banned, expect refusals on traffic sent with A's `uprof_` ID, while the action has no effect on customers B and C.